Most privacy teams hold positions on data processing agreements (DPAs) yet seldom put them in writing, according to the setup skill of Anthropic's privacy-legal plugin. Getting them recorded correctly matters because `/dpa-review` redlines each inbound DPA against the team's standards, fallbacks and never-accepts, and the skill cautions that incorrect positions produce incorrect redlines every time. The 3-4 minute segment that captures these positions is Part 2 of the plugin's cold-start interview.